# Comparing the Tools of the AthenaHQ Plugin for Claude

The AthenaHQ plugin's listing in the Claude marketplace names its tools, and the names sort into three kinds: tools that add, change or approve items, tools that delete items, and tools that retrieve data.

| Kind | Listed tools include |
|---|---|
| Create, edit, approve | `add_brand_facts`, `approve_brief`, `create_content`, `create_location`, `create_pillar`, `create_prompts`, `create_saved_view`, `create_topic`, `edit_content` |
| Delete | `delete_brand_facts`, `delete_content`, `delete_location`, `delete_pillars`, `delete_prompt`, `delete_topic` |
| Retrieve | `get_ai_search_value`, `get_attribute_metrics`, `get_attribute_time_series`, `get_attributes`, `get_brand_facts`, `get_citation_rate_cumulative`, `get_citation_rate_time_series`, `get_competitor_attribute_metrics`, `get_competitors` |

Many of the names match the plugin's workspace management capabilities, which let users create and manage prompts, topics, locations, tags, saved views, brand facts, content pillars and tracked URLs. Locations have `create_location` and `delete_location`, and topics have `create_topic` and `delete_topic`.

Singular and plural forms do not always match within a pair. The creation tool for prompts is plural, `create_prompts`, while the deletion tool is singular, `delete_prompt`. Content pillars reverse this pattern with `create_pillar` and `delete_pillars`.

Brand facts appear in all three kinds. They are the one item whose creation tool begins with "add" instead of "create": `add_brand_facts` sits beside `get_brand_facts` and `delete_brand_facts`.

Among the retrieval tools, citation rate has two names, one cumulative and one a time series. Attributes have `get_attributes`, `get_attribute_metrics` and `get_attribute_time_series`, plus a competitor version in `get_competitor_attribute_metrics`.